Returning users and first-time visitors follow the same path when they log in to a website or app with a Claude account. The app directs the person to Claude and gets a code in return. It trades that code for an ID token, then looks up the person's account or creates it. In Sign in with Claude (beta), this sequence runs on every click of the Claude sign-in button, which the developer adds to the login page.